Using a member's browser and using a member's computer are controlled separately on Claude Enterprise. Claude in Chrome handles the browser, with a setting found under **Organization settings** in claude.ai. For computer use during web chats, mobile chats and cloud runs of scheduled tasks, the control is Computer access, which customer-managed encryption keys (CMEK) leave off with no way to enable it. That control has no say over Claude Desktop chats on the same computer.